**Which Plugins API call re-scans a version? I've been polling it with reads, hoping that kicks off the content scan again.**

No such call exists, and reading a version through the Plugins API never starts a scan. Two routes lead to a new scan of unchanged files.

First, if the plugin is organization-owned and in a `manual` marketplace, upload the same files as a new version. That version gets its own scan.

Second, use the retry in claude.ai, if claude.ai offers one. It scans the plugin's waiting version or, when there is none, the served version that members receive. It cannot target any other version, so a release pipeline's new build is out of its reach.

When neither route is available to you, contact support.